IDs with the `rbac_group_` prefix are used in Plugins API installation settings, the resource that decides who can use an organization-owned plugin in a Claude Enterprise organization. An installation setting can apply to the whole organization or to one group. The Plugins API's five resources are plugins, plugin versions, installation settings, shares, and plugin marketplaces, and groups are not among them. The `rbac_group_` IDs are supplied by the group endpoints of user management.